**Which redirect URI Box needs for Claude Desktop**

The address `http://127.0.0.1:53280/callback` is the redirect URI to register in Box when connecting Claude Desktop on third-party inference to Box's MCP server. It is entered in the Box Admin Console at the start of setup, following the steps in Box's remote MCP server guide. That step produces a client ID and a client secret, which the admin copies for the later steps. Box calls what is created here integration credentials for the Box MCP server.